`include_inherited=true`, sent on any Claude Tag API `GET` request that returns channels or workspaces, fills `settings` with the values that apply once inheritance from broader levels is resolved. In that response, `enabled` and `guest_policy` are never `null`. Java and PHP spell the parameter `includeInherited`, and C# and Go spell it `IncludeInherited`. Such a read returns `503` if the API can't read one of the levels, and sending the request again is the fix. The API is in beta for Claude Enterprise organizations only.